**Q: What goes under "Outputs" in the privacy-legal profile, and do I maintain all of it by hand?**

One field takes care of itself: the date of the last policy-monitor sweep is updated automatically. That sweep crawls saved work to detect when practice has drifted ahead of the written privacy policy.

The "Outputs" section of the practice profile template, in the privacy-legal plugin of Anthropic's claude-for-legal repository, also records the folder where completed PIAs (privacy impact assessments), DPA (data processing agreement) reviews and triage results are saved. It holds the file naming convention, or "ad hoc" if there is none, along with the path or URL of the published privacy policy and the date when that policy was last updated.